A team running a contract-review assistant for a small law office changed their model from Claude Sonnet 5.5 to Claude Sonnet 5.6. No request failed, but they want to confirm that the new model works at the level their old setup used. Their code never specified one.

The setting to check is effort. When a Messages API request sets no effort level, Claude Sonnet 5.6 runs it at `medium`. Claude Sonnet 5.5, Claude Sonnet 5 and Claude Sonnet 4.6 ran the same request at `high`. The request still succeeds, so nothing warns the team about the drop.

They have two options. Setting effort to `high` explicitly keeps them at the level they had before. Alternatively, they can run sample contracts at several effort levels on Claude Sonnet 5.6 and choose one from the results.